Suppose a team wants Claude Code's auto mode classifier to trust its source control org and build buckets while the default environment entries stay in effect. The custom entries go into `autoMode.environment` as strings, together with one extra element that stands for the defaults:

```json
{
  "autoMode": {
    "environment": [
      "Source control: github.example.com/acme-corp and all repos under it",
      "Trusted cloud buckets: s3://acme-build-artifacts, gs://acme-ml-datasets",
      "$defaults"
    ]
  }
}
```

That element is the literal string `"$defaults"`, and any position in the array works.